**Self-hosted Claude Managed Agents: two paths in**

Self-hosted Claude Managed Agents is offered on request, and the route depends on your situation. Without access, contact your Anthropic account team to ask for it. If you are a member of a Claude Console organization that has already been granted access, sign in to the Claude Console at https://platform.claude.com and switch to that organization.